An application that calls Claude Opus 4.8 for some requests and Claude Haiku 5.5 for others has two lifecycles to watch. Both can be checked at one address, since Claude Platform tracks status and retirement commitments for all Claude models together rather than for Claude Opus 4.8 alone. Open https://platform.claude.com/docs/en/about-claude/model-deprecations to reach that page, titled "Model deprecations".